Claude Models on Google Cloud (Anthropic managed) is an offering that Anthropic announced as generally available on October 22, 2026. It gives Google Cloud customers the full set of Claude Platform features while using Google Cloud IAM credentials, Google Cloud billing, and commitment retirement, which means that Claude usage draws down a customer's existing Google Cloud commitment. Anthropic's announcement was titled "The full Claude Platform, available on Google Cloud."